Authenticating to the Access Transparency transparency log (beta) works like any other Compliance API call, provided that the Compliance API is enabled for your organization. A request presents a Compliance Access Key and states an API version, as in this curl request for the verifier keys:

```bash
curl --fail-with-body -sS \
  "https://api.anthropic.com/v1/compliance/transparency_log/keys" \
  -H "x-api-key: $ANTHROPIC_COMPLIANCE_ACCESS_KEY" \
  -H "anthropic-version: 2026-10-21"
```

The key travels in `x-api-key`, and the version travels in `anthropic-version`.